Jane already works in one of your Claude Enterprise organizations and should now be part of the directly created Engineering group. With her user ID, the group ID and an Enterprise Admin API key scoped to `write:rbac_groups`, one request does it, and an `rbac_group_member` object describing her membership comes back. That request is `POST /v1/organizations/rbac_groups/{rbac_group_id}/members` in the Admin API, written in the Python SDK as `members.add`:

```python
import anthropic

client = anthropic.Anthropic()

added = client.beta.organization.rbac_groups.members.add(
    "rbac_group_01UvWxYzAbCdEfGhIjKlMn",
    user_id="user_01AbCdEfGhIjKlMnOpQrSt",
)

print(added.user_id, added.email)
```